The judge model in the end-to-end evaluation of the Claude Cookbook guide on retrieval augmented generation (July 2, 2024) treated omissions and additions differently. In the recorded run, Claude 3.5 Sonnet marked a response incorrect when it missed or replaced a key point of the Correct Answer, the reference used for grading. Naming only one of two expected methods was enough to fail. Extra unverified information did not cause a failure, provided it did not contradict the Correct Answer and the core points were captured.